**Q: Provider block for Claude on Google Cloud. I guessed `platform = "gcp"` and a `project` argument. Close?**

Close, but both names are different. For Claude Models on Google Cloud (Anthropic managed), the beta Anthropic Terraform provider takes three arguments: `platform = "google_cloud"`, `google_cloud_project` and `workspace_id`.

```hcl
variable "google_cloud_project" { type = string }
variable "workspace_id" { type = string }

provider "anthropic" {
  platform             = "google_cloud"
  google_cloud_project = var.google_cloud_project
  workspace_id         = var.workspace_id
}
```

Don't add `organization_id` or `profile`, since the provider refuses both on this platform. It uses Google Cloud's credentials instead of Claude API credentials, and fewer resources are available than on the Claude API.